**Checklist: before merging a change to Claude's effort level**

Effort is the Claude API setting that determines how many tokens a model spends on a task. Confirm each item below before a new level goes to production.

- [ ] **The level is written into the request.** Defaults vary from one Claude model to another, so the code states its effort level and does not inherit one.
- [ ] **Every tested level is valid for this configuration.** The sweep used only levels that the model accepts in combination with the `thinking` setting that the code actually sends.
- [ ] **The sweep went in both directions.** Levels above the model's default were tested alongside those below it. A sweep that only steps downward is incomplete.
- [ ] **An eval made the choice.** The levels were run on a scored set of the application's own tasks, because a lower level gives up some capability and only the eval shows how much that matters.
- [ ] **Timing runs were interleaved.** The levels alternated over the test period. No level was run to completion before the next one began, since seconds shift with traffic load, time of day and the network.
- [ ] **Added cost was counted.** If the chosen level is higher than the current one, it is a latency lever that costs money. The amount that it adds per task was checked against the application's cost limit. The same accounting applies if the change also moves the application to a larger Claude model.

An unchecked timing item calls for a rerun. An unchecked cost item calls for a per-task cost figure before approval.